Accelerating early-stage life sciences R&D is the purpose of a Claude plugin that gives access to preclinical databases and research tools for target prioritization, genomics analysis and literature search. Benchling, Open Targets, Owkin, Wiley, Synapse, ChEMBL, ClinicalTrials.gov, bioRxiv, BioRender and PubMed are its connectors. Anthropic lists it as bio-research in anthropics/knowledge-work-plugins on GitHub.